Two engineers on a birdwatching log app disagree during code review. A response from `claude-sonnet-5-6` stopped early. One engineer follows the handling described for the feature in use on that screen, while the other points out that the request also opted into token-based continuation of turns.

The second engineer's point decides it. That option is Resumable Messages, a Claude API beta with the header `resumption-2026-10-08`. For a request that enables it, the Resumable Messages fixes replace the steps that other Claude Platform features give for the same stop.

The app's handler should therefore check whether the request enabled Resumable Messages. If it did, and the turn is unfinished with no usable token, the options are to retry an earlier resuming request, start again, or ask Claude to continue. The replacement applies only to requests that enable the feature.